**Editing both messages before a tokenless continuation**

Asking Claude to finish a stalled turn without a resumption token means editing two messages before sending. The new `user` message begins with one `tool_result` per `tool_use` block that wasn't skipped; after a refusal, those are error results and the tools stay unrun. From the turn's blocks, drop each `server_tool_use` or `mcp_tool_use` that is neither answered nor skipped, plus each `connector_text` with no tool call or `fallback` block after it. Incomplete text reaches Claude only when copied into a final `text` block of the `assistant` message. Together these edits prepare the turn for a new message in Claude Platform's Resumable Messages beta.